Setting `execution_identity` at agent creation is required for Managed Agents scheduled deployments (beta) on Claude Platform on AWS, where each run creates its session as an IAM role in your AWS account. The value has this shape:

```json
{"type": "aws_role", "role_arn": "arn:aws:iam::123456789012:role/example-role"}
```

The role must belong to the same AWS account. It can be set only when the agent is created, and the Claude Console cannot be used to set it.